**Glossary for readers of Claude Code Analytics API responses**

These terms come up when working with `/v1/organizations/usage_report/claude_code`, the Admin API endpoint that reports an organization's Claude Code activity.

**Actor.** The party that the activity is attributed to, which is either a user or an API key.

**Record.** One entry in the response. An actor is not limited to one record per day. The API emits a separate record for every combination of `terminal_type`, `customer_type`, `subscription_type` and `is_remote` values that the actor had on that day.

**Daily aggregation.** Metrics are rolled up by day, and a request returns exactly one day. The `starting_at` parameter picks which day.

**Data freshness.** Metrics become available with a delay of up to 1 hour. The delay is there for consistency, so very recent activity may be missing from a response.

**Cursor.** An opaque token that marks where the next page of results begins. After a first request with `starting_at` and `limit` (say `limit=20`), repeat the same `starting_at` and pass the cursor from the response as `page`, for example `page=page_MjAyNS0wNS0xNFQwMDowMDowMFo=`. Pagination with cursors is stable and is meant for large datasets.

**Tool usage metrics.** Acceptance and rejection rates for the actions of individual Claude Code tools: Edit, MultiEdit, Write and NotebookEdit.

**Estimated cost.** The cost figure reported next to token usage. Both are split by Claude model, and the cost is an estimate, so label it as one wherever you display it.